Mateo, a field consultant, has an iPhone enrolled with his employer through Apple User Enrollment. He opens Company Portal to get the work version of Claude and sees this message: "This device needs to be managed before you can install apps." He files a ticket asking whether his enrollment has failed.

The message comes from a limit on this enrollment type. On devices enrolled with Apple User Enrollment, Microsoft Intune can't install an app that was added as an "iOS store app", and Company Portal shows that notice.

For Claude for Intune, the managed version of Claude for iOS for Enterprise plan organizations, employees with these devices install the app from the App Store themselves. Mateo searches for "Claude Intune", which is separate from the standard Claude app, installs it, and signs in with Microsoft. His phone needs iOS 18.0 or later.